Someone who needs a quick answer or wants to think a problem through is pointed by Anthropic to chat. A person with work they would prefer to hand off is pointed to Claude Cowork, and an engineer who wants agentic coding without living in a terminal is pointed to Claude Code. Those are the three surfaces of Claude Desktop, as Anthropic laid them out in its June 22, 2026 announcement.